`claude-fable-5-2` and `claude-mythos-5-2` are two model names that the Anthropic Python SDK (anthropic-sdk-python) added in version 2.7.0, released on 2026-11-09. Both were introduced together in that release, which also brought parent organization filtering and grouping to the usage and cost reports and the `user_profile.program_status_updated` webhook event.